Inside a parliamentary-debate search tool is a constant, written long ago, that allows 750,000 words per request. The developer is moving the tool to Claude Fable 5.2, sees a 1M-token context window, and leaves the number alone.

The constant is now too generous. A tokenizer splits text into the tokens that a model counts, and the current one was introduced with Claude Opus 4.7. On it, 1M tokens is roughly 555k words, or about 2.5M Unicode characters. Models before Claude Opus 4.7 fit about 750k words into 1M tokens, which is where the old figure came from.

A 700,000-word session of debates is within the older estimate but over the current one. For Claude Fable 5.2, the developer should size requests against roughly 555k words or 2.5M characters, treating both as approximations.